Lucía is assembling a shared collection of HTTP requests for her infrastructure team and has reached the one that adds a trusted identity provider to their Anthropic organization. The headers panel is still empty.

That request is Create Federation Issuer in the Claude API, `POST /v1/organizations/federation_issuers`, which registers an OpenID Connect (OIDC) issuer for workload identity federation. Its curl example sends three headers:

```bash
-H 'Content-Type: application/json'
-H 'anthropic-version: 2026-10-21'
-H "Authorization: Bearer $ANTHROPIC_API_KEY"
```

Authentication travels in `Authorization: Bearer`. Whatever the variable is called, its value must be an OAuth access token with the `org:admin` scope, from `ant auth login --scope org:admin` or a workload identity federation rule. Admin API keys are not accepted. `Content-Type: application/json` describes the JSON body, and `anthropic-version`, an optional header on this endpoint, is set to `2026-10-21`.